**Q: Isn't an MCP Server just tool use with a new name? A coworker told me they're the same thing.**

Your coworker has a common misconception. MCP Servers and tool use are complementary, but they are different concepts. A Model Context Protocol (MCP) server provides pre-built tool schemas and functions, so it answers the question of where the tools come from. Tool use is about how Claude actually calls those tools. Take a `get_repos` tool for GitHub: a GitHub MCP Server supplies its schema and function, and Claude calling that tool is tool use. The two work together, with MCP settling who creates and maintains the tool implementations.